A travel app receives a response in which Claude asks for both a web search and a lookup in the app's own fare database. The search has no result yet, and the developer wonders whether to answer it with a placeholder.

No placeholder is needed. In the Claude Messages API, this is a mixed `tool_use` response: a server tool (web search) waits while the client tool, which your code runs, goes first. To continue:

1. Keep the earlier messages and add the response's `content` unchanged as an `assistant` message.
2. Add a user message holding only `tool_result` blocks, one per client `tool_use` block. The waiting call gets none.
3. Send the same `tools` array, so the waiting server tool is still defined.

```json
{
  "role": "user",
  "content": [
    {
      "type": "tool_result",
      "tool_use_id": "toolu_01PjgRJLbXrXEMZwDNYLnBqk",
      "content": "Lowest fare: $312"
    }
  ]
}
```

Requests with Resumable Messages (beta) enabled follow that feature's steps instead.